Retry logic cannot recover from one kind of HTTP 429 on Claude Platform on AWS. When an organization's usage for the calendar month has reached the amount that its usage tier allows, resending the request fails again. Access returns when the next month starts (00:00 UTC on the first day), or earlier if the organization requests a higher tier and moves to it. This stop is the monthly spend cap, and the Start, Build, and Scale tiers each have one.